**`echo | sudo tee -a /etc/synthetic.conf`: ending an unfinished last line**

This command terminates the final line of `/etc/synthetic.conf`:

```bash
echo | sudo tee -a /etc/synthetic.conf
```

You need it while preparing a Mac for Claude Managed Agents memory stores on a self-hosted worker (beta), when `cat -et /etc/synthetic.conf` shows a last line without the `$` that marks a line end. Run it first, then add the `mnt` line. It isn't needed when `cat -et` prints nothing or says `No such file or directory`. In those cases add the `mnt` line directly, because the append command creates a missing file.